# Test specification: smoke test for parallel tool calls on `claude-opus-5-6`

**Purpose.** Confirm that a Python service using the Claude API receives several tool calls in one response and routes them properly.

**Environment.** `ANTHROPIC_API_KEY` is set. The request uses `model="claude-opus-5-6"` and `max_tokens=1024`.

**Fixtures.** Two tools are defined, each with `name`, `description` and `input_schema`. The first looks like this:

```python
{
    "name": "get_time",
    "description": "Get the current time in a given timezone",
    "input_schema": {
        "type": "object",
        "properties": {
            "timezone": {
                "type": "string",
                "description": "The timezone, e.g. America/New_York",
            }
        },
        "required": ["timezone"],
    },
}
```

The second, `get_weather`, has the same shape with a required string `location`.

**Input.** "What's the weather in SF and NYC, and what time is it there?" This question should trigger parallel calls.

**Detection.** With `response` returned by `client.messages.create`, keep the blocks whose `type` is `"tool_use"`:

```python
tool_uses = [block for block in response.content if block.type == "tool_use"]
if len(tool_uses) > 1:
    for tool in tool_uses:
        print(tool.name, tool.input, tool.id)
```

**Pass criteria.**

1. More than one block is found, which shows that the calls were made in parallel.
2. Each block's `name` selects the matching handler, and its `input` reaches that handler.
3. Each block's `id` labels the corresponding `tool_result` through `tool_use_id`.
4. All results sit in one user message, one per call, with no text ahead of them.

**Execution note.** Weather and time lookups are independent and read-only, so the harness may run them concurrently for lower latency, which is usually safe for such operations.